**Admin API workspace endpoints on Claude Platform on AWS**

The Admin API workspace endpoints manage Claude Platform on AWS workspaces and don't require the `anthropic-workspace-id` header, which inference and resource requests use to name their target workspace. Create and list act on the organization as a whole. Get, update, and archive act on a single workspace, and they take that workspace's ID in the URL path.